**Retrying the archive call for a federation rule**

Q: My cleanup script timed out halfway, and I'm not sure which federation rules it already archived. Is it safe to run the whole thing again, or will the timestamps get overwritten?

A: Run it again. The Claude API's Archive Federation Rule endpoint (`POST /v1/organizations/federation_rules/{federation_rule_id}/archive`) is idempotent, meaning a repeated call on the same rule leaves the outcome unchanged. When the rule is already archived, the response returns it with the original `archived_at` timestamp, not the time of the retry. A rule first archived at `2019-12-27T18:11:19.117Z` still reports that value however many times your script archives it afterward.